**Validate tool calls** and file checks each add a waiting point to Inference hooks, a feature only for Claude Enterprise organizations. Enforcement already adds your AI security server's round trip to every governed request. With **Validate tool calls** on, a response that produces a tool call frame also pauses for its verdict, and with file checks on, so does each checked upload. Both of these waits occur in shadow mode too. Keep verdicts quick, and load-test the server ahead of a rollout to a large organization.